Two-pass escalation on Claude Opus 5.5 tries each task at `low` effort, then repeats only the failed tasks at `high`. Effort is the Claude Platform setting that trades cost for intelligence. Worked out task by task from Anthropic's Opus 5.5 runs on its SWE-bench Pro coding subset, this policy solved 96.4% to 97.5% of problems, depending on which runs were paired, for about $0.17 USD. A single pass with everything at `high` solved 94.8% to 95.8% for $0.29 USD, so the two-pass policy came out ahead on both solve rate and cost.